**Q: Fibery plugin for Claude: what does it do, and where is it listed?**

The Fibery plugin has two jobs. It connects Claude to your workspace in Fibery, a modular work platform, and it teaches Claude how to build there. In practice, you describe a process and get it set up in Fibery. The listing gives roadmaps, CRM, hiring and OKRs as examples of processes you might describe. You can find the plugin in the Claude marketplace at claude.com/marketplace/plugins/fibery-connector, where the page has an "Add to Claude" link.